**Why a provisioned person can be locked out of Claude after a valid Entra login**

A person can have a seat provisioned in a Claude organization, authenticate successfully through Microsoft Entra ID, and still be denied access. One cause is an SSO/SCIM email mismatch: SCIM provisioning took the address from one Entra attribute, while the single sign-on (SSO) login sent it from a different one. Nearly identical values are not enough, because Claude pairs logins with seats primarily by email and accepts only an exact string match. The scenario arises on Enterprise plans and in Console organizations with SCIM provisioning.